**I assumed Claude Desktop would need its own set of accounts. What should I set up for users before connecting it to Claude for Government?**

There is no separate set: Claude Desktop connected to Claude for Government signs users in to the same accounts as the Claude for Government portal. Before you deploy, check two things with your tenant administrators for each user. First, the user must be able to sign in, which means a routing rule covers them. Second, the user must have a seat tier with at least one model enabled. Include your own test account in that check, since the same two conditions apply to the account you use to try the app.